Greta manages the engineering budget at a medical-device startup and wants yes and no buttons for colleagues who ask to spend more in the company's Anthropic organization. Her developer wrote one Rust `match` with an arm for each button, and the compiler reports that the arms have incompatible types.

In the Anthropic Rust SDK, a spend limit increase request is decided through `client.organization().spend_limits().increase_requests()`. The `approve(IncreaseRequestApproveParams)` method sends `POST /v1/organizations/spend_limit_increase_requests/{spend_limit_increase_request_id}/approve`, and `deny(IncreaseRequestDenyParams)` sends a `POST` to the same path ending in `/deny`. The return types differ, which explains the error: awaiting `approve` returns `IncreaseRequestApproveResponse`, while awaiting `deny` returns `SpendLimitIncreaseRequest`. Each arm has to handle its own result type.

```rust
// -> IncreaseRequestApproveResponse
client.organization().spend_limits().increase_requests().approve(approve_params).await

// -> SpendLimitIncreaseRequest
client.organization().spend_limits().increase_requests().deny(deny_params).await
```